A trial's population should match two things: the phase of the trial and how far the study intervention (the drug, biologic or device) has come in development. Protocol writers describe that population, along with participant recruitment, in numbered subsections and leave the top-level heading empty. These instructions open Section 5, Study Population, of the NIH/FDA clinical trial protocol template included in the clinical-trial-protocol skill in the anthropics/healthcare GitHub repository.